**Getting raw reads for a published GEO study**

Reanalyzing a published dataset with an nf-core pipeline requires the study's raw reads, as FASTQ files, on local disk. Anthropic's bio-research plugin (anthropics/knowledge-work-plugins) fetches them from ENA, a choice that its GEO/SRA acquisition guide explains by describing ENA as "faster than SRA". The tool that does this job in the plugin's nextflow-development skill is the `download` command of `sra_geo_fetch.py`, which needs a GEO study ID and an output directory passed with `-o`:

```bash
python scripts/sra_geo_fetch.py download <GEO_ID> -o <OUTPUT_DIR>
```